**Q: I'm new to Linux, and my Zoom Meeting SDK program prints a "swrast" message I can't make sense of. Is something missing from my machine?**

If the message is the one below, the fix is to install Mesa packages:

```
libGL error: MESA-LOADER: failed to open swrast
```

The Meeting SDK Linux reference in the partner-built Zoom plugin (anthropics/knowledge-work-plugins) files this as a libGL (Mesa) error and gives one command per distribution:

```bash
# Ubuntu
apt-get install mesa-libGL mesa-dri-drivers

# CentOS
yum install mesa-libGL mesa-libGL-devel mesa-dri-drivers
```

Both commands install `mesa-libGL` and `mesa-dri-drivers`. The CentOS command adds a third package, `mesa-libGL-devel`.